**`token_lifetime_seconds` (Update Federation Rule)**

`token_lifetime_seconds` is an optional number in the body of the Claude API's Update Federation Rule endpoint. It replaces the lifetime, in seconds, of access tokens minted via the workload identity federation rule, with a minimum of 60 and a maximum of 86400. Minted tokens are capped at `max(60, min(this value, 2 × remaining assertion validity))` seconds, so the configured value is not always reached.

```json
{
  "token_lifetime_seconds": 3600
}
```